A set of flashcards covering one topic serves a single use, while a flashcard app that lets each person choose a topic and generate new cards is interactive and can be shared with more people. Asking Claude for the app in place of the fixed set is the example Anthropic chose on June 25, 2025 to show what changes with AI-powered artifacts, meaning artifacts that have AI capabilities embedded directly in them.